`BASH_TOOL` is one of the two tools that the main loop of Claude's Python orchestration mode example sends with each request:

```python
tools=[WORKFLOW_TOOL, BASH_TOOL],
```

It lets the model write shell commands, and the example runs them directly on your machine with no sandbox. Orchestration mode fans work out to parallel subagents, so several agents with this access can be active at once. Limit the example to a directory and environment you are comfortable exposing. Any adaptation that goes beyond local experimentation needs sandboxing added first.